Asking an agent to "Review the auth module" in an existing Claude Managed Agents session means delivering that text as an event. With the Java SDK, the text becomes a user message event through `BetaManagedAgentsUserMessageEventParams`, and the event is placed in an `EventSendParams`. Those parameters travel with `session.id()` to the beta method `client.beta().sessions().events().send`.

```java
var message = BetaManagedAgentsUserMessageEventParams.builder()
    .addTextContent("Review the auth module")
    .build();
client.beta().sessions().events().send(session.id(),
    EventSendParams.builder().addEvent(message).build());
```